A backend developer at a logistics firm needs to rename a shipping-rate function in a PHP service. Before touching it, he wants to know where it is defined, which files call it, what arguments it takes, and whether his edit breaks anything.

In Claude Code, the PHP LSP plugin covers each of those questions for `.php` files. It integrates Intelephense, a PHP language server, and enables six features: code completion, signature help, go to definition, find all references, symbol search and real-time diagnostics. Go to definition locates the function, find all references lists its callers, signature help shows its parameters, and real-time diagnostics flag problems in the edited code. Symbol search finds names across the project, and code completion helps when writing new calls.

Besides the plugin itself, he needs Intelephense installed globally with `npm install -g intelephense`.